Data-handling restrictions can depress three connector numbers in the Claude Enterprise Analytics API on any date. Customer-managed encryption keys have this effect, and so do some other restrictions. The numbers are `distinct_connectors_used_count` in user activity and, in connector usage, `distinct_user_count` and `unclassified_call_count`. An organization that isn't sure whether it falls under such a restriction can get the answer from its Anthropic account team.